Delegation instructions are lines in a system prompt, skills, or agent files that tell the model to hand work to subagents. If Claude Fable 5.2 is starting more subagents than tasks require, these lines are the first thing to review, ahead of any rewrite of the subagent tool's description. Edits to the system prompt belong in new conversations only, because resuming a stored conversation after changing `system` can fail the prefix check and return a 400 error.